**Claude Tag across multiple channels**

Claude Tag lets Claude run independently across multiple channels, with several tasks in progress at once. In this arrangement Claude does work that used to require repeated prompts from a person. With Claude active in several channels, that person can delegate and steer work at the level of a team rather than handling one task at a time.